A procurement analyst has been asked to fill in a comparison grid of legal software for her company's in-house lawyers. One column asks which kinds of work each tool covers, and she needs a short, accurate entry.

For Legora, a legal work platform powered by Claude, the Claude Marketplace listing answers under the heading "What you can do." It names four uses: legal research, contract review, due diligence, and drafting. Legora describes each briefly. Research searches regulatory sources and case law. Contract review finds deviations from standard terms. Due diligence goes through transaction documents at volume. Drafting produces first versions of agreements and memos. The analyst enters those four items in the column and marks them as Legora's claims, because the provider writes its own listing.